**Working out which customer a Safety Case concerns**

*Suppose a Safety Case comes up months from now on our Enterprise Frontier Safeguards (EFS) platform. With hundreds of customers calling Claude through us, how would I figure out whose it is?*

Prepare for it at request time. Whenever a Claude API response has a message ID (the value that starts with `msg_...`), write that ID to your log together with the user profile ID you sent in the `anthropic-user-profile-id` header. Do this for each response that carries such an ID. The resulting pairs can help you trace Safety Cases to a customer, and they serve the same purpose for Access Transparency records.